**`event_deltas[]=agent.message` is definitely on my Claude Managed Agents stream URL. Buffered events arrive, but zero `event_start` or `event_delta`. Next thing to check?**

Find out which thread ran the turn. With the opt-in confirmed on this connection, missing preview events mean the turn ran on a thread other than the one you are reading. Live previews are thread-scoped: the session-level stream previews only the primary thread, and a child thread's previews go only to that child's own stream. List the session's threads to identify the one that ran:

```
GET /v1/sessions/{sid}/threads
```

Then open `GET /v1/sessions/{sid}/threads/{tid}/stream` for that thread, adding `event_deltas[]` again because the opt-in is per connection. The thread endpoints are beta-gated, so include the managed-agents beta header or you will get a 404.